Must a partner's product say that its agent runs on Claude? It does not have to: a company integrating the beta Claude Managed Agents feature can ship under its own name alone. If the company decides to mention Claude, the wording has to follow a list of allowed and disallowed names, in which "Claude Agent" is accepted and "Claude Code Agent" is not. That list is part of Anthropic's branding guidelines for Managed Agents.